**Dropping the "connect first" step in an MCP client**

Priya builds a recipe assistant that talks to a grocery-lookup server over the Model Context Protocol (MCP). Her first design has a start-up stage in which client and server settle on a version, and all real requests wait in a queue until that stage ends.

For MCP specification revision `2026-07-28`, she can remove that stage. This revision has no negotiation handshake. Each request carries its own protocol version, and the server accepts or rejects each request independently. If the server supports the version on a request, it returns the result. If it does not, it returns an `UnsupportedProtocolVersionError`, and the client retries with a version that both sides support.

This applies to `2026-07-28` and later. Revisions `2025-11-25` and earlier establish a session with an `initialize` handshake.